Claude has just produced a quarterly report for a nonprofit, and the volunteer who maintains the group's scripts wants to save it to disk and look up its details. When Claude uses Skills, its packages for tasks like creating documents, the generated files are returned as `file_id` attributes. The Skills cookbook's CLAUDE.md in anthropics/claude-cookbooks says to fetch them with `client.files.download(file_id)` and marks `client.files.content(file_id)` as wrong. The download method is generally available in SDK 2.x, and `client.beta.files` still works. Information about the file comes from a separate call, `client.files.retrieve_metadata(file_id)`.

```python
content = client.files.download(file_id)
metadata = client.files.retrieve_metadata(file_id)
```

The volunteer can also lean on the cookbook's `file_utils.py`, whose helper functions handle extracting file IDs and downloading the files.